**`McpInput` is an open object**

`McpInput`, the TypeScript Agent SDK's type for MCP tool arguments, constrains neither field names nor field values. It is left open on purpose: every MCP server defines its own parameters, so the SDK type does not list them.

```typescript
type McpInput = {
  [k: string]: unknown;
};
```

The type alone therefore does not tell a developer which fields a given MCP tool accepts. That information lives in the tool schema of the server that provides the tool.